Chapter order is the intended path through Anthropic's GitHub course on prompting Claude. A learner opens `01_Basic Prompt Structure` first and then moves through nine chapters in sequence, each made of one lesson and its accompanying exercises, with more advanced methods kept for an appendix. This layout belongs to the Prompt Engineering Interactive Tutorial, which was written for retired models and is now unmaintained.